The **HIPAA compliance** card in the Claude Console tells an organization admin whom to contact when self-serve HIPAA readiness is blocked. A disabled **Enable** button means contacting Anthropic support (https://support.claude.com) or the account team. A missing card means contacting the Anthropic sales team (https://claude.com/contact-sales), unless the card is hidden because the company confirmed that the organization doesn't process protected health information. In the sales case, Anthropic executes the Business Associate Agreement (BAA) and enables HIPAA readiness.